Embarrassed by a spreadsheet full of blank cells and inconsistent formats, a data volunteer at a workforce program plans to give Claude a tidy one-page summary instead, or perhaps the first 50 of 500 rows, as material for the annual impact report.

Uploading the raw source data is the better choice. Claude can handle messy spreadsheets, incomplete datasets and varied formats, so the files do not have to be condensed first. With the actual data, Claude can spot trends, calculate metrics and create visualizations that the volunteer might not have considered. If there are 500 rows of participant outcomes, all 500 should be uploaded, because Claude can find patterns across the complete dataset that would not be visible in a sample.

He attaches the full spreadsheet, describes the report he needs, and verifies critical metrics against the records before the report is shared.